How does an agent learn when to use a tool and what to pass to it? Samuel, who writes software for a plant nursery, faces that question while adding a watering-schedule lookup to his Claude agent on Amazon Bedrock.

Two string attributes in the Anthropic Terraform provider's `anthropic_beta_bedrock_agent` resource carry this information. `tools.custom.description` describes what the custom tool does, and it is shown to the agent to help it decide when to use the tool. `tools.custom.input_schema` holds the JSON Schema that defines the tool's expected input parameters. Because its type is String, Samuel writes the schema as JSON text with escaped quotation marks.

```terraform
tools = [{
  custom = {
    name         = "watering_schedule"
    description  = "Looks up how often a plant needs water."
    input_schema = "{\"type\": \"object\", \"properties\": {\"plant\": {\"type\": \"string\"}}}"
  }
}]
```